`pulseaudio --check || pulseaudio --start` is the command that the Zoom plugin's Linux PulseAudio guide uses to start PulseAudio for the Zoom Video SDK. It checks first and starts PulseAudio only if it is not already running. In that guide, part of the video-sdk skill in the anthropics/knowledge-work-plugins repository, this is the second configuration step, after creating `~/.config/zoomus.conf`.

```bash
pulseaudio --check || pulseaudio --start
```